On Monday morning, Ingrid finds Claude Code sessions that have sat on her team's servers since Friday. Each asked its user for permission to do something, and the user had gone home. Until now she has found these by asking around in chat.

Her servers belong to a Claude Code self-hosted environment (public beta, Team and Enterprise plans), and the runner process that executes cloud sessions on them publishes a series suited to the job. `claude_code_self_hosted_runner_session_idle_seconds{session_id,client_platform}` is a Prometheus gauge, one per session, of the seconds since that session went idle. It is useful for terminating sessions stuck on an unanswered permission prompt.

Ingrid chooses a threshold of her own, here one hour, and reads the `session_id` label to identify which sessions to end:

```
claude_code_self_hosted_runner_session_idle_seconds > 3600
```